A houseplant-care app runs an A/B test between Claude Haiku 5.5 and Claude Fable 5.2 with identical request code. That code replaces old photo descriptions in earlier messages. One arm keeps answering while the other returns errors.

Both models run the preserved-thinking prefix check, which tests whether the conversation before a replayed thinking block (stored reasoning) is unchanged. The field `prefix_mismatch_behavior` chooses the outcome of a failed check, and the app never sets it. The unset result depends on the model:

| Model | Observed | Edited history, field unset |
|---|---|---|
| Claude Haiku 5.5 | 2026-10-14 | recorded a `thinking_mismatch_allowed` entry |
| Claude Fable 5.2 | 2026-11-25, Claude API | returned a 400, with or without the beta header |

The team can stop editing earlier messages or set `"drop_block"`, which drops the affected blocks instead of failing. On Claude Haiku 5.5, that mode requires `thinking: {"type": "adaptive"}`.